**My async tool fetches web pages in the background. The late result starts with our own job ID, so I skip the handling we apply to regular tool output. Reasonable?**

No, apply the same handling. With async tools on the Claude API, a late result is the `tool_result` block that delivers a slow call's output after you first answered with `"status": "running"`. It remains tool output, and it should be handled as untrusted whether or not it repeats the job ID. The ID has a narrower use: with several calls running at once, it can help Claude tell which call an output belongs to. It says nothing about whether the fetched text that follows it can be trusted.